# How to build a tool-only SMS assistant with the Anthropic Python SDK

These steps follow the chatbot in the Claude Cookbook "Tool choice" notebook (published May 15, 2024).

**1. Define the tools.** Each entry in the Claude API's `tools` list is an object with a `name`, a `description`, and an `input_schema` that describes the arguments:

```python
{
    "name": "send_text_to_user",
    "description": "Sends a text message to a user",
    "input_schema": {
        "type": "object",
        "properties": {
            "text": {
                "type": "string",
                "description": "The piece of text to be sent to the user via text message",
            },
        },
        "required": ["text"],
    },
}
```

Add a second tool, `get_customer_info`, in the same shape. Its one required input is the string `username`, and the Python function behind it returns the customer's email, username, and earlier purchases.

**2. Send the request.** `system_prompt` holds your instructions for Claude, and `tool_choice={"type": "any"}` requires a tool call while leaving the selection to Claude.

```python
from anthropic import Anthropic

client = Anthropic()
MODEL_NAME = "claude-haiku-5-5"

messages = [{"role": "user", "content": user_message}]
response = client.messages.create(
    system=system_prompt,
    model=MODEL_NAME,
    max_tokens=4096,
    tools=tools,
    tool_choice={"type": "any"},
    messages=messages,
)
```

The notebook picked Claude Haiku 5.5 because it accepts forced `tool_choice`. The same setting gets a 400 error from Claude Opus 5.5, Claude Sonnet 5.5, and Claude Fable 5.1.

**3. Run the requested tool.** Check that `response.stop_reason` equals `"tool_use"`, take the last block with `response.content[-1]`, and confirm that its `.type` is `"tool_use"`. The block's `.name` tells you which function to run, and its `.input` dictionary supplies the arguments, such as `tool_inputs["text"]` after assigning `.input` to `tool_inputs`. Finish with a fallback branch for a tool name that your code does not recognize.